Do you need to nest a custom Agent Skill's files in a folder before uploading them to the Claude Skills API? In the current API, no: `SKILL.md` can be at the upload's root, and the files are stored under the same paths as a nested upload would give. The nesting requirement, a top-level directory with the same name as the Skill's `name`, applies to uploads that send the `skills-2025-10-02` beta header.